**Environment, session, sandbox: three terms and their lifetimes**

Three terms in Claude Managed Agents (beta) are easy to confuse. An *environment* is a stored sandbox configuration, created once and referenced by ID. A *session* runs an agent on tasks. A *sandbox* is the Linux container in which that session's agent works.

The environment remains until someone archives or deletes it. A sandbox belongs to one session: every session receives its own instance, even when many sessions point at the same environment. In this Python SDK example, `client` is the SDK client, and `agent` and `environment` already exist:

```python
first = client.beta.sessions.create(
    agent=agent.id,
    environment_id=environment.id,
)
second = client.beta.sessions.create(
    agent=agent.id,
    environment_id=environment.id,
)
```

A file that the agent writes in `first` is not visible in `second`, because sessions share no filesystem state. A new cloud sandbox is not empty, however. Common language runtimes, databases and command-line tools come preinstalled.

Four Python calls manage existing environments:

| Call | Effect |
| --- | --- |
| `client.beta.environments.list()` | Lists environments |
| `client.beta.environments.retrieve(environment.id)` | Fetches one environment |
| `client.beta.environments.archive(environment.id)` | Makes it read-only, with no new sessions |
| `client.beta.environments.delete(environment.id)` | Deletes it |

An environment made for a one-day experiment therefore persists after the experiment ends, until one of the last two calls is made.